Deep into a day-long migration of a large codebase, a backend developer sees a notice in the Code tab of Claude Desktop: the session was compacted. He is puzzled, because his model has a 1M-token context window and he was nowhere near that limit.

This is auto-compact, which compacts a long session automatically. In third-party (3P) deployments, Claude Desktop v18.19841.1 (2026-12-01) changed it in the Code tab: on a model with a 1M-token context window, Claude Code compacts a long session near 400K tokens and shows a notice that says so.

If the developer wants to keep 1M for that model, he types this command in the Code tab:

```
/autocompact 1m
```